Checking Microsoft Ads measurement, namely Universal Event Tracking (UET), conversion goals, Microsoft Click ID (MSCLKID), CAPI and offline conversion readiness, is the purpose of one skill in the Microsoft Ads Optimizer plugin that Automations.app publishes in the Claude marketplace. The skill that runs this audit is microsoft-ads-conversion-qa.